**Getting from a session to the ID of its repository mount**

Code that knows a Claude Managed Agents session but not the ID of its mounted GitHub repository can ask the API. In the Anthropic Java SDK (beta namespace), the session's resources are fetched, one entry is chosen from the returned collection, and that entry is read as a repository before its identifier is taken. The names involved are `resources().list(...)`, `.data()`, `.asGitHubRepository()` and `.id()`, in that order:

```java
var listed = client.beta().sessions().resources().list(session.id());
System.out.println(listed.data().get(0).asGitHubRepository().id());
```